The address mcp.featurebase.app is the endpoint for one connector in the Claude marketplace. That connector is named Featurebase, and it is the one item packaged in the plugin of the same name, which connects Claude to Featurebase for support, feedback, CRM, ticket and help center work. Anyone checking which host the plugin's connector reaches will find this address on the Featurebase listing.